**Recipe: MCP tools in Go, with a summarized history mid-run**

*Goal:* let Claude use the tools of a local MCP (Model Context Protocol) server through the Go SDK's beta tool runner, and condense the conversation once it grows long.

*Before coding,* run `go get github.com/anthropics/anthropic-sdk-go/v2/mcp`. The program imports that package for the conversion to runner tools, and `github.com/modelcontextprotocol/go-sdk/mcp`, aliased `mcpsdk`, for the MCP client.

*Open the session* in the function that will also run the conversation:

```go
mcpClient := mcpsdk.NewClient(&mcpsdk.Implementation{Name: "my-app", Version: "1.0.0"}, nil)
session, err := mcpClient.Connect(ctx, &mcpsdk.CommandTransport{Command: exec.Command("mcp-server")}, nil)
if err != nil { log.Fatal(err) }
defer session.Close()
```

The deferred close is safe only if this function outlasts the runner. Closing the session before the runner is done breaks the rule for MCP-backed tools.

*Build the runner.* Range over `session.Tools(ctx, nil)`, convert each entry with `mcp.NewBetaTool(mcpTool, session)`, check the errors, and append the results to a `[]anthropic.BetaTool` named `tools`. With `params` as the `anthropic.BetaMessageNewParams` for the request:

```go
runner := client.Beta.Messages.NewToolRunner(tools, anthropic.BetaToolRunnerParams{BetaMessageNewParams: params, MaxIterations: 5})
```

*Summarize when needed.* List `anthropic.AnthropicBetaCompact2026_09_04` in `Betas`. Step through the run with `NextMessage()`, and at the chosen point call `CompactBeforeNextTurn(anthropic.BetaCompactionConfigUnionParam{})` on the runner. A summary then replaces the history. The run is still in progress at that point, so the MCP session stays open.